"You can use pypdf, or pdfplumber, or PyMuPDF, or pdf2image, or..." is a confusing line to put in an Agent Skill, since it presents many choices without picking one. Unless several approaches are necessary, the instructions should commit. A clearer version tells Claude to use pdfplumber for text extraction and to switch to pdf2image with pytesseract for scanned PDFs requiring OCR. The first line illustrates the anti-pattern of offering too many options; the rewrite follows the pattern of one default with an escape hatch.